**Troubleshooting: my MCP App looks cramped after the user expands it in Claude**

*Symptom.* On web or desktop, a user clicks your MCP App's fullscreen button. The app switches to its wide full screen layout, but the columns are squeezed and content overflows.

*Likely cause.* The app opened in Claude's side panel rather than full screen. A fullscreen request triggered by a click or key press opens the side panel wherever one is available, and the user continues to full screen from there. If no panel is available, the request opens full screen when Claude offers that mode. Inside the panel, the app reads the display mode `fullscreen`, exactly as it does in true full screen. Any layout logic that treats `fullscreen` as "I have the whole window" will therefore misjudge the space.

How little space might there be? The panel opens by default at about half the width of the chat area, and users can drag it down to about 320px. Icon buttons at the top of the panel let them go on to full screen or return to the conversation, so the width can change at any time.

*Fix.* Lay out by the container's size and stop branching on the mode. The host passes layout hints through `hostContext`, and MCP Apps always fill their container's width with no fixed breakpoints supplied. Build responsively from 320px up to fullscreen, using container queries and the `hostContext` CSS variables. A two-column view can then collapse to one column whenever the container is narrow, whether the app sits in a resized panel or on a phone.